# Review of a firewall change request for Claude for M365

The request below covers the Claude for M365 add-ins for an organization that signs in with Claude accounts and sends inference to `api.anthropic.com`, which is the Anthropic API (1P) configuration. The rollout includes Outlook, MCP connectors, and work across apps.

```text
pivot.claude.ai
claude.ai
api.anthropic.com
appsforoffice.microsoft.com
graph.microsoft.com
```

**Comment 1: sign-in can't complete.** The `claude.ai` sign-in and approval pages open in the user's web browser and load their scripts and stylesheets from `assets-proxy.anthropic.com`. Without it the approval page stays unfinished and nobody can approve a sign-in. Add `hcaptcha.com` and `*.hcaptcha.com` as well, or approval can fail with a message that the browser couldn't be verified. All three are always required in 1P.

**Comment 2: one Microsoft script host is missing.** Including `appsforoffice.microsoft.com` is right, because every Office add-in needs the Office.js runtime script from it. Its companion `ajax.aspnetcdn.com` serves the Microsoft Ajax JavaScript Library, and Microsoft lists it as required for Microsoft 365. Both hosts are mandatory in third-party platform (3P) deployments too.

**Comment 3: Outlook is half covered.** The mailbox and calendar API at `graph.microsoft.com` needs a Graph token, which comes from Microsoft Entra ID sign-in via Nested App Auth at `login.microsoftonline.com`. In 1P that domain is required only for Outlook; in 3P it is always required.

**Comment 4: two features have no route.** Connector tool calls pass through `mcp-proxy.anthropic.com`, and work across apps uses the WebSocket bridge `bridge.claudeusercontent.com`.

Entries to add:

```text
assets-proxy.anthropic.com
hcaptcha.com
*.hcaptcha.com
ajax.aspnetcdn.com
login.microsoftonline.com
mcp-proxy.anthropic.com
bridge.claudeusercontent.com
```